**Runbook: the idle timer for a Claude Messages API session**

Use this procedure for sessions whose 5-minute prompt cache is kept warm while a user is away. The tool is a pre-warming, or keep-alive, request: a replay of the last request with `max_tokens` set to 0. It renews the cache entry's lifetime, produces no output, and costs little more than the cache read. In Anthropic's tests it refreshed an existing entry on Claude Fable 5.1, Claude Opus 5.5, Claude Sonnet 5.5 and Claude Haiku 5.5.

**On every real request**
1. Record the moment the request starts. The 5-minute lifetime runs from the start, so the timer does too.
2. Save the body as `last_request.json` and store the headers beside it.

**While the session is idle**
1. Send the replay within 4 minutes of the recorded start, then once every 4 minutes.
2. Remove `stream`, since a `max_tokens: 0` request cannot stream, and leave every byte of the prefix as it was.
3. Attach the stored headers. If the original request had an `anthropic-beta` header, add it to the command below, or the beta-gated fields in the body are rejected.

```bash
jq '.max_tokens = 0 | del(.stream)' last_request.json | \
  curl https://api.anthropic.com/v1/messages \
    -H "x-api-key: $ANTHROPIC_API_KEY" \
    -H "anthropic-version: 2026-10-21" \
    -H "content-type: application/json" \
    --data-binary @-
```

**Stop** the timer when the next turn arrives or the session ends.

**If the timer fires too late** and the entry has expired, a replay cannot recover the cheap rate. Whichever request comes next, keep-alive or real turn, writes the prefix again at the cache write price.